# Side by side: an invalid cursor and an expired cursor

Reading a transcript through the Claude Compliance API's `GET /v1/compliance/apps/sessions/local/{session_id}/messages` can fail on the `page` parameter in two ways. The endpoint serves local sessions, which run on users' machines. Both failures are a 400 `invalid_request_error`, so the message tells them apart, and their remedies point in opposite directions.

The invalid cursor:

```text
The page parameter is not a valid cursor for this request.
```

The expired cursor:

```text
The page cursor has expired. Restart the walk without a page parameter; results will reflect the current retention boundary.
```

| | Invalid | Expired |
| --- | --- | --- |
| Rule broken | The token must decode and match the session and `order` it was issued for | The token must be used within 24 hours of the start of the walk |
| Typical cause | Token altered or truncated after storage; token from another endpoint, parent organization, session, or sort order | The walk began more than 24 hours ago |
| Also returned by the local session list | Yes, for any `page` value it cannot decode | This expiry applies to cursors on the messages endpoint |
| Fix | Send the unmodified `next_page` from the previous response to the same endpoint and session | Begin again with no `page` parameter |

A walk is one pass through the pages. The invalid case lets the existing walk continue once the original token goes back to the place it came from. Expiry ends the walk for good.

A fresh walk can also return less than the old one did. It applies the retention boundary in force at the moment it starts, so messages that aged out of the retention period since the earlier attempt are missing from the new results.